Per-user overrides, meaning spend limits that apply to a single member, are the only limits that the Spend Limits API lets a Claude Enterprise organization write. They are set with `POST /v1/organizations/spend_limits`. The API has no way to set a seat-tier, group, or organization-level default. Those three kinds of default are configured in claude.ai Organization settings. The API itself is not available to Claude Platform (Claude Console) organizations.